A developer at a furniture retailer wants to send thousands of product descriptions to Claude as one job and collect the answers later, but she cannot find where that lives in the Anthropic C# SDK. The feature is the Message Batches API, which takes a list of message requests together. In C#, she reaches it through `client.Messages.Batches` on an `AnthropicClient`. Three methods there cover the life of a job: `Create` submits the requests, `Retrieve` fetches the batch again so its status can be checked, and `ResultsStreaming` returns the results.

```csharp
AnthropicClient client = new();

var batch = await client.Messages.Batches.Create(new BatchCreateParams { Requests = [ /* requests */ ] });
batch = await client.Messages.Batches.Retrieve(batch.ID);
// once batch.ProcessingStatus is "ended":
await foreach (var item in client.Messages.Batches.ResultsStreaming(batch.ID))
{
    Console.WriteLine(item.CustomID);
}
```